Resources, Prompts and Tools, along with other server capabilities, each get a section when an MCP (Model Context Protocol) server is examined in the Python MCP SDK's browser-based MCP Inspector. In version 1 of the Inspector, these sections become visible once the server has been started with the "Connect" button, and they sit in the navigation bar. This layout describes version 1; `mcp dev` currently opens version 2.